A courier company's dispatch agent has a route-lookup tool whose parameter is `vehicle_id`. Now and then Claude Sonnet 5.5 sends `vehicleId` instead. The developer's code replies with a bare "invalid input" and marks the job for a human dispatcher.

A more specific reply lets the model repair the call itself. Return a `tool_result`, the block that carries a tool's outcome back to the model, with `is_error: true`, and spell out the exact name that was expected:

```text
Unknown parameter "vehicleId". The expected name is "vehicle_id".
```

Given the precise name, Claude Sonnet 5.5 usually corrects the call on its next turn. The same approach works when a tool name arrives in the wrong letter case, such as `bash` for `Bash`. The correction is usual, not guaranteed, so the dispatch agent should keep the human handoff for a call that stays wrong.